# Worked example: a scope list for a Zoom Phone management tool

Suppose a developer is building a tool that manages Zoom Phone blocked lists, auto receptionists and auto receptionist policies. The scopes come from `granular-scopes.md`, a reference in the OAuth skill of the Zoom plugin (`partner-built/zoom-plugin` in anthropics/knowledge-work-plugins). That file maps Zoom API endpoints to granular OAuth scopes and draws on developers.zoom.us/docs/integrations/oauth-scopes-granular. Phone scopes follow `phone:<action>:<resource>` with an optional `:admin` or `:master` ending. The three resources here are listed only with a suffix, and this example picks `:admin`; each scope also has a `:master` form.

Blocked lists need five scopes, for creating, getting details, listing, updating and deleting, in that order:

```
phone:write:blocked_list:admin
phone:read:blocked_list:admin
phone:read:list_blocked_lists:admin
phone:update:blocked_list:admin
phone:delete:blocked_list:admin
```

Auto receptionists take another five, covering get, list, add, update and delete. The last one belongs to the endpoint that deletes a non-primary auto receptionist.

```
phone:read:auto_receptionist:admin
phone:read:list_auto_receptionists:admin
phone:write:auto_receptionist:admin
phone:update:auto_receptionist:admin
phone:delete:auto_receptionist:admin
```

Policies use a separate resource, `auto_receptionist_policy`, with five endpoints but only four scopes. The read scope gets a policy, the write scope adds a policy subsetting, and the delete scope removes a subsetting. The update scope is shared by "Update an auto receptionist policy" and "Update a policy subsetting".

```
phone:read:auto_receptionist_policy:admin
phone:write:auto_receptionist_policy:admin
phone:delete:auto_receptionist_policy:admin
phone:update:auto_receptionist_policy:admin
```

The finished list has fourteen scopes for fifteen endpoints.